`vault_credential.refresh_failed` is a vault webhook event in Claude Managed Agents, which is in beta on the Claude API and Claude Platform on AWS. It fires when an `mcp_oauth` credential cannot be refreshed. Two causes lead to it: the refresh token is invalid, or the OAuth server returned an irrecoverable error.